A librarian in Montréal is cataloguing recipe collections and builds document locations from titles copied out of old web pages, such as `/recettes/crème-brûlée.md`. The copied titles look fine on screen, but they may hide invisible characters or encode accents in different ways.

In a Claude API memory store (beta), each memory is a text document with a `path`, and that path has character rules. It must be in Unicode Normalization Form C. It can't include control characters, format characters, the line separator U+2028 or the paragraph separator U+2029.

Before calling `POST /v1/memory_stores/{memory_store_id}/memories`, the librarian's script normalizes each title and rejects the forbidden characters, using Python's standard library:

```python
import unicodedata

path = unicodedata.normalize("NFC", raw_path)
if any(unicodedata.category(c) in ("Cc", "Cf") or c in "\u2028\u2029" for c in path):
    raise ValueError("forbidden character in path")
```